Two weeks ago a memory leak in Hana's search service was patched and labelled "monitoring" in the weekly on-call notes. It never paged again, so the following write-up said nothing about it, and the team lost track of an issue nobody had confirmed as fixed.

When Claude Cowork writes the on-call handoff brief, including the previous version prevents this gap. Hana puts last rotation's brief, for example `handoff-2026-W16.md`, in the working folder that she points Cowork at, next to the handoff template and runbook index. With that earlier brief as context, anything marked "monitoring" last rotation carries forward into the new handoff instead of getting dropped.